To have Claude run Python on a set of files, a developer working with the Messages API combines two pieces. The files are uploaded with the Files API, and Claude is given a tool that lets it run Python on them. That second piece, which Anthropic provides, is the code execution tool. Adding it is one of the outcomes of Claude Academy's course "Tool use with the Messages API".